**Q: I clicked "Allow for all tasks" on a plugin's tool, but my scheduled Cowork task isn't covered. Our admin says the lifetime setting is 0, which I assumed equals not set?**

Zero counts as set. As of Claude Desktop v6.28899.2 (2026-11-19), when the managed key `mcpScheduledTaskApprovalLifetimeDays` had any value, including 0, a person's "Allow for all tasks" did not cover scheduled Cowork tasks. This concerns tools of a plugin's remote MCP server that Claude Code runs.

With the key unset, the choice did cover scheduled tasks, unless `mcpPersistentAlwaysAllowEnabled` was `false`. Unsetting the key is not retroactive: a choice you made while it was set still doesn't cover scheduled tasks after your admin removes it.